"Where is the call that creates a workspace record?" asks a developer at a solar installer. One of the company's Slack workspaces belongs to its organization but is absent from List Slack Workspaces, and he wants it there before a field-crew launch.

The Claude Tag API, in beta for Claude Enterprise organizations only, has no dedicated call for this. A workspace that you own but that isn't set up (Claude Tag holds no settings record for it) gets set up in either of two ways: by Claude's first use in it, or by your first Set Up Slack Channel request for a channel inside it.

His simplest path is to send Set Up Slack Channel for the crew's launch channel, passing Slack's own workspace and channel IDs. No other endpoint sets up a workspace, and no endpoint removes one, so his script can't undo the workspace setup through the API.